**Working out the address of a server behind a tunnel**

Before an MCP server behind a Claude Enterprise MCP tunnel can be added in claude.ai, someone has to assemble its address. Gather three values: the name of the server's route, the domain shown on the tunnel's page, and the path that the server uses. With a route named `docs`, a tunnel domain of `abc123.tunnel.anthropic.com` and a path of `/mcp`, joining them gives `https://docs.abc123.tunnel.anthropic.com/mcp`. That joined string is the connector URL for the server's custom connector.